**Memo to a new teammate: why our Claude eval runner times the whole case**

You asked why the runner for our Claude app's eval limits each case's total duration when a "nothing received lately" timer seems enough. The reason is streaming. A streaming connection that has hung can keep sending keepalives, small signals that the connection is open, for an indefinite time. An inactivity timer treats those as activity and may never fire, so the case holds its concurrency slot and the run waits.

The only dependable way to get the slot back is a hard wall-clock ceiling on the total time of each case, one that ignores whether the stream appears alive. When the ceiling fires, the runner fails the case and records a timeout. It does not write a zero.

Please keep in mind what the ceiling cannot do. It releases the slot, and it stops any further retries for that case. It has no ability to abort the request underneath, so the timed-out call may go on running in the background after the runner has moved on.

The reason for writing "timeout" instead of zero is that timeout is one of four failure classes, and every failed attempt records one of them:

- refusal
- harness-or-serving error
- timeout
- genuine failure

If all four were flattened into a zero, the score column could not tell a stalled connection from a wrong answer. Those situations need different handling, and only the recorded class lets us separate them when we review a run.